All the slow background checks in a real estate assistant's conversation have finished, so its developer wants to tidy up by removing the pause-related entry from the tool list. Another idea is to add that entry only when the first slow job starts.

Both ideas work against async tools on the Claude API, where a slow custom tool call gets a running result (`"status": "running"`) first and late results afterward. The entry is the wait tool:

```json
{ "type": "wait_20261101", "name": "wait", "max_wait_seconds": 600 }
```

Removing it isn't allowed while `messages` still contain a running result or a late result. That holds even once every call has ended. Adding it midway changes `tools`, which affects prompt caching and preserved thinking. Declare the wait tool on the conversation's first request and keep it on each later request that sends `tools`.